"Request requirements" is a heading inside the migration guide for Claude Sonnet 5.6, the guide that helps developers bring code over from an earlier Claude model. Under that heading, Anthropic covers the settings that can lead to a 400 error on `claude-sonnet-5-6`, with forced tool use, prefill, and sampling parameters given as examples. The direct link is https://platform.claude.com/docs/en/models/sonnet-5-6/migration-guide#request-requirements, where the `#request-requirements` anchor jumps to that part of the guide.